**Decision guide: how to start with QuickBooks in Claude**

The Intuit QuickBooks listing on claude.com describes a plugin that handles day-to-day QuickBooks Online bookkeeping and accounting inside Claude, such as sorting bank transactions into categories, reconciling accounts, sending invoices and running reports. It gives different directions to different kinds of users.

**Are you new to QuickBooks?**
You can create your company while setting up the plugin, and then connect your bank. By the listing's account, Intuit QuickBooks starts categorizing and analyzing your transactions right away.

**Do you currently use "[Retiring] Intuit QuickBooks"?**
Connect Intuit QuickBooks to migrate and keep using QuickBooks in Claude. The listing states that [Retiring] Intuit QuickBooks will be deprecated in January. The two names differ only in the bracketed word "[Retiring]", so check which one you have connected.

**Are you an accountant?**
The listing tells accountants to use Intuit Accountant Suite [Beta], and it ends that direction with the note "Available in the U.S. only."

| Your situation | Direction on the listing |
|---|---|
| New to QuickBooks | Create a company during setup and connect a bank |
| Using [Retiring] Intuit QuickBooks | Connect Intuit QuickBooks to migrate |
| Accountant | Use Intuit Accountant Suite [Beta] |